**`pluginId` on agent and skill entries (TypeScript Agent SDK)**

`pluginId` is an optional field on the `agents` and `skills.skillFrontmatter` entries in the response of `getContextUsage()`, and it requires TypeScript Agent SDK v0.3.304 or later. It names the plugin that an agent or skill comes from, as an ID in the form `name@marketplace`. For a plugin that didn't come from a marketplace, the text after `@` names the plugin's origin instead, such as `inline` for one loaded through the `plugins` option. Entries that don't come from a plugin have no `pluginId`.